**Worked example: what the weather and investment runs did**

The Claude Cookbook recipe "Tool search with embeddings" (November 24, 2025) contains two recorded runs of its Python conversation loop. Its code sets the model to `claude-sonnet-5-5`, sends the beta header `advanced-tool-use-2025-11-20`, and answers tool calls with mock data. The `tool_search` tool is the client-side search that returns matching tool definitions.

*The plan.* For "What's the weather like in Tokyo?", Claude is supposed to search for weather tools with `tool_search`, get their definitions back in the tool result, and then use one of them.

*The weather run.* The recording took a shorter route. In turn 1 Claude invoked `get_weather` with `{"location": "Tokyo"}` and made no `tool_search` call. The mock result reported a temperature of 75, unit fahrenheit, and partly cloudy conditions.

*The investment run.* Asked about $10,000 at 5% annual interest for 10 years with monthly compounding, Claude again skipped the search and invoked `calculate_compound_interest` in turn 1:

```json
{"principal": 10000, "rate": 5, "years": 10, "frequency": "monthly"}
```

The mock function returned a `final_amount` of 16470.09 and `interest_earned` of 6470.09.

*Between the turns.* In both runs the loop handed the output back with the same two lines:

```python
if tool_results:
    messages.append({"role": "user", "content": tool_results})
```

Here `tool_results` is the list of `tool_result` blocks gathered for a single Claude turn. It held one executed tool's output in these runs, and it would carry `tool_search` references in the same single user message had Claude searched. Both conversations ended with a final answer in turn 2.